**One automatic attempt to reach the side panel**

Claude makes a single try at moving an MCP App view (the app's rendered UI) from the conversation to the side panel on the server's request. Two things must happen first: the view starts, and the tool call returns with no error. The destination is the side panel only, since full screen isn't opened through a preference. A server triggers the attempt by giving `preferredDisplayMode`, an extension to `_meta.ui` that other hosts may not read, the value `fullscreen`.